**Q: I missed the window, and the copy and download buttons for Dispatch are gone from Claude Desktop. Is everything lost?**

Your files are still on the computer. Once those options are removed, Claude Desktop can no longer copy or download data from Dispatch (the retired Claude Cowork beta feature), but the Dispatch files stay on your computer. They live in a folder named `local-agent-mode-sessions`. To reach it:

- **macOS:** open `~/Library/Application Support/Claude`, then open `local-agent-mode-sessions`.
- **Linux:** open `~/.config/Claude`, then open `local-agent-mode-sessions`.
- **Windows:** search for `local-agent-mode-sessions`.

When you find what you need, copy the files out instead of moving or deleting them.